Reaching Claude Code does not require staying in a terminal window. A user can also work through the desktop app, through IDE extensions, at claude.ai/code, via Remote Control from a browser, or from CI/CD pipelines. Together with the terminal, these six access points are what Claude Code calls its interfaces, the surfaces for sending prompts and viewing Claude's work.